**"Tracing is only for the newest Claude models", right?**

*We still run `claude-haiku-4-5-20251001` for one service. I figured OpenTelemetry needed something recent like `claude-opus-5-6`, so I never tried it.*

No upgrade is needed. OpenTelemetry tracing on Claude Platform is available on every model, and both `claude-haiku-4-5-20251001` and `claude-opus-5-6` are among the supported ones. The thing to check is your platform together with the API you call. The Messages API is traceable on all seven listed platforms. Managed Agents is listed for the Claude API, Claude Platform on AWS, and Claude Models on Google Cloud (Anthropic managed), but it has no entry for Amazon Bedrock, Amazon Bedrock (bedrock-runtime), Claude Models on Google Cloud (Google managed), or Microsoft Foundry.